**The Slack MCP config is the same JSON for Cursor as for Claude Code, isn't it?**

No, the Slack plugin's README in knowledge-work-plugins gives a different configuration for each. Both define a `slack` entry under `mcpServers` with the URL `https://mcp.slack.com/mcp`, but the authentication part differs. Cursor's version uses an `auth` block:

```json
{
  "mcpServers": {
    "slack": {
      "url": "https://mcp.slack.com/mcp",
      "auth": {
        "CLIENT_ID": "3660753192626.8903469228982"
      }
    }
  }
}
```

Claude Code's version has an `oauth` block instead, with `clientId` and `callbackPort`, and also sets `"type": "http"`:

```json
"oauth": {
  "clientId": "1601185624273.8899143856786",
  "callbackPort": 3118
}
```

The two client IDs are different values as well.